A week or two is the period within which maintainers aim to give initial feedback on a pull request to the repository of Claude for Teachers agent skills. Nothing is merged until a minimum of one maintainer has reviewed it, and that rule covers all pull requests. Both points are stated under "Review process" in the CONTRIBUTING.md of anthropics/k12-teacher-skills on GitHub.